The MCP Server Card Working Group gives its WG Leads autonomous authority over three kinds of decision: meeting logistics and scheduling, prioritization of proposals within the group, and triage and closure of in-scope SEPs (specification proposals). SEP triage and closure must come with a documented rationale. Technical design within scope is settled by WG consensus, and approving a WG Member is up to WG Member sponsors.